Seating charts are the specialty of a wedding-planning agent on the Claude API. Its developer wanted session summaries to group guests by table and added one line of guidance saying so. Afterwards the agent lost track of which placements the couple had already approved. The summaries come from compaction, the server-side edit that summarizes a long conversation and continues, and the guidance was passed as its `instructions` string. A custom `instructions` string replaces the default summarization prompt; it is not added to it. With only the formatting request left, nothing asked the summary to keep the task-critical state that the default would have preserved. The fix is to write `instructions` as a complete summarization prompt: keep approved placements, unresolved conflicts, the headcount and the next step, and also group guests by table.